Each new model has pushed the ceiling higher, Anthropic's customer case study says of a legal AI company that it describes as built to capture whatever comes next. That company, Spellbook, relies on foundation models such as Claude. Its CEO, Scott Stevenson, credited the approach of "building on top of foundation models and capturing the gains of their continued improvement" for what he called "an incredibly differentiated product."